**The `model` field of Create Agent on Amazon Bedrock**

`model`, in the beta Create Agent endpoint (`POST /anthropic/v1/agents`) for Claude Managed Agents on Amazon Bedrock, takes an inference profile ID such as `us.anthropic.claude-sonnet-5-5`. The prefix of that ID, for example `us.`, `eu.` or `global.`, decides where the model runs. Send the ID as a plain string, or as `id` (1 to 256 characters) in an object:

```json
{"model": "us.anthropic.claude-sonnet-5-5"}
```

```json
{"model": {"id": "us.anthropic.claude-sonnet-5-5"}}
```